**Argo CD, `kubectl apply` and Kustomize installs of a Claude Enterprise MCP tunnel**

Argo CD and `kubectl apply` (including Kustomize) are ways to manage a Claude Enterprise MCP tunnel on Kubernetes. Some tasks have tool-specific steps for them: applying a change, for example, uses a manual sync in Argo CD, and a rendered chart with `kubectl apply`. Wherever the tool has no instructions of its own, the install follows the Helm instructions, unless a step says otherwise.